**Handling reimbursements that show up in two systems**

Employee reimbursements can appear in both Ramp and Expensify. Anthropic's Small Business plugin handles the overlap in its report-builder skill with the rule it already uses for payment processors: a single system is named as the source per report, that choice is stated, and the remaining system contributes only its unique detail. Beyond reimbursements, these two connectors provide card spend, receipts and expense categories, which help with expense reports and reveal spending that the accounting ledger has not recorded yet.